An integration developer is debugging a call to a partner's service that expects its key inside the request body, and she suspects the stored secret is only being filled in on headers. She can check this with `anthropic_beta_vault_credentials`, the data source in the Anthropic Terraform provider (public beta) that lists a vault's credentials in `items`. The nested attribute `items.auth.environment_variable.injection_location` describes where in the outbound request the secret value is substituted, using two read-only Booleans. `body` says whether the placeholder is substituted in the request body. `header` says whether the placeholder is substituted in request header values. If `header` is `true` and `body` is `false` for her credential, substitution happens in header values and not in the body.